**Q: Can I fill the prompt cache ahead of time without getting a reply from Claude? Right now I send a throwaway request with `max_tokens` at 1, since I figured zero would be rejected.**

Zero is accepted. In the Claude Messages API, `max_tokens` is the maximum number of tokens to generate, and its minimum value is 0. Setting it to `0` in a `POST /v1/messages` request populates the prompt cache without generating a response, so you don't need the one-token workaround. The relevant part of the request body is:

```json
{"max_tokens": 0}
```

When you do want the model to answer, send a request with `max_tokens` above zero.